A systems administrator at a university replaces the GitHub token that an agent deployment uses to clone a private repository. He puts the new value into his Terraform configuration, and Terraform does not notice any difference.

This happens because `authorization_token_wo` in the `anthropic_beta_deployment` resource of the Anthropic Terraform provider is write-only. Terraform never stores it, so it cannot tell when the value changes. The fix is its companion, `resources.github_repository.authorization_token_wo_version`. It can be set to any number and should be changed whenever the token changes. A change sends the configured token to the API in place. The version number itself is not sent to the API.

His version was 1, so he changes it along with the new token:

```terraform
authorization_token_wo         = "<new token>"
authorization_token_wo_version = 2
```